A board-game companion app lets players ask Claude about a rulebook PDF. It worked all of Saturday, but on Monday every question about that rulebook failed, although the C# code and the saved file ID had not changed. The upload code included `ExpiresInSeconds = 86400`.

That setting explains the symptom. In the Claude Files API, `ExpiresInSeconds` sets a file's expiry in seconds from the upload, and 86400 is one day. A Claude API message that references an expired file fails, so the saved ID no longer works in a `FileDocumentSource`.

Because the expiry can't be changed later, the developer uploads the rulebook again with `client.Files.Upload` (Anthropic C# SDK 12.41.0 or later, no beta header) and saves the new ID. Storing `ExpiresAt` from the returned `FileMetadata` lets the app see when a file with a time limit will stop working.